Holding a codebase's architecture together while Claude Code works at roughly 10,000 lines of code a day is the topic of a Code with Claude session listed on claude.com. The speaker is a founder whose project took the win at a Claude Code hackathon. That project is called Elisa, and the session page presents its founder as the one explaining how the architecture stayed coherent at that pace.